A platform engineer at a logistics startup already pays for a cloud sandbox service and wants each of her team's agent sessions to run in a container of its own there. She also wonders whether the agent's shell and file tools would need rewriting to work in that setting.

The Daytona demo in Anthropic's anthropics/claude-quickstarts repository, at `managed-agents/self-hosted-sandboxes/daytona/`, covers her case. It runs managed-agent sessions in Daytona sandboxes, one sandbox per session, and a webhook from Anthropic starts the process. The self-hosted environment acts as a work queue, and every claimed session receives its own sandbox.

No tool rewriting is needed. Daytona sandboxes are full Linux containers, so the default toolset works as it is: `bash`, `read`, `write`, `edit`, `glob` and `grep`.